Tomasz has two fixes in mind for the Model Context Protocol (MCP) community pages. One repairs a broken link on the communication page. The other rewrites a rule on that same page. He planned to bundle both into one change.

The MCP Governance Working Group treats them differently. It stewards content under `docs/community/` covering governance, contributor-ladder, sep-guidelines, working-interest-groups, communication, antitrust, and project policies. The link repair is an editorial revision, like a typo fix or a clarification, and the group's Leads land those autonomously with a documented rationale. The rule change is substantive, so it starts with Working Group consensus and follows the charter's Authority & Decision Rights. For governance documents other than the Governance document itself, that means consensus to sponsor, a Process SEP, and a Core Maintainer vote. Pages owned outside the group are an exception: the group only proposes changes to those.